**Q: When I hand a consulting agreement to Anthropic's IP clause review skill, what does it look at first?**

The assignment language. The `ip-clause-review` skill, part of the `ip-legal` plugin in Anthropic's claude-for-legal repository, labels Step 2 of its workflow, the assignment gap check, as the highest priority. After a quick orienting read of the agreement, Claude is told to check the assignment wording before reviewing the other clauses. This applies to employment agreements, consulting agreements, SOWs (statements of work) and work-for-hire contracts. It also applies to any other agreement where the company should be receiving an assignment of the counterparty's IP in the work product. A consulting agreement is squarely on that list, so the clause transferring the consultant's IP to your company gets examined first.